An organization whose policy insists on customer-owned storage, or insists that Anthropic Human Review stays off, has to update that policy before scripting a bucket detach. The detach is the Admin API workspace update that takes a workspace off your own bucket in the Enterprise Frontier Safeguards (EFS) beta. Sent while such a policy is still in force, the request can come back with `workspace_policy_violation`.